**Where compaction sits inside a C# request object**

Compaction is expressed in the Anthropic C# SDK as an item in a list of edits. Working outward from that item, `new BetaCompact20260112Edit()` goes into `Edits`, and the object that owns `Edits` goes into the `ContextManagement` property of the beta request. Context editing is configured at the same place. Since the feature is in beta, the request also sets `Betas = ["compact-2026-01-12"]`. The class that owns the list is `BetaContextManagementConfig`.

```csharp
var config = new BetaContextManagementConfig
{
    Edits = [new BetaCompact20260112Edit()],
};
var betaParams = new MessageCreateParams   // beta namespace
{
    Model = "claude-opus-5-6",
    MaxTokens = 16000,
    Betas = ["compact-2026-01-12"],
    ContextManagement = config,
    Messages = messages,
};
```